**Q: I copied my error enum from `code_execution_tool_result_error` to cover bash errors in the Claude Messages API. They're identical, right?**

They differ by one value. The `error_code` of a `bash_code_execution_tool_result_error`, the error form of the `content` in a `bash_code_execution_tool_result` block, is one of five strings: `invalid_tool_input`, `unavailable`, `too_many_requests`, `execution_time_exceeded` or `output_file_too_large`. The first four match `code_execution_tool_result_error`, but `output_file_too_large` is not in that object's list, so the copied enum is missing it.

```json
{
  "type": "bash_code_execution_tool_result_error",
  "error_code": "output_file_too_large"
}
```

Add the fifth value to the bash enum.